Tenable Hexa AI is available through Claude Marketplace. A customer who is eligible can put a portion of their Anthropic commitment toward the purchase. The option depends on eligibility, and it covers a portion of the commitment. The product is the Claude-powered agentic AI engine of the Tenable One Exposure Management Platform.